**Q: Can I just run the normal backup restore procedure end to end on self-hosted Claude Managed Agents and re-pause my agents when it finishes?**

Don't run it to the end. Follow the "Restore a database backup" procedure, but stop before its "Start the old server" step. From that point, start only the servers and leave sandboxes stopped. The restore undoes pauses made after the backup, and running the servers alone lets you pause those agents again before any sandbox starts.

Check one thing before starting the servers: whether you've rotated the encryption key since the backup was taken. If you have, give your server both keys first, then start it.